**We page on-call for every `session.thread_status_terminated`, and many turn out to be harmless. Isn't termination always a crash?**

It isn't. In Claude Managed Agents (beta), `session.thread_status_terminated` means that a thread has ended and takes no more input. An unrecoverable error is one possible cause, and archiving the thread is another.

Routine operation also leads there. An advisor thread terminates once its consultation is over. For a workflow run, the server archives the run's threads on its own, without your application asking. The event therefore tells you to stop sending input to that thread, but the event type alone doesn't establish that something failed.